**`ANTHROPIC_GOOGLE_CLOUD_PROJECT` and `ANTHROPIC_GOOGLE_CLOUD_LOCATION` in Claude Code**

`ANTHROPIC_GOOGLE_CLOUD_PROJECT` gives Claude Code the Google Cloud project ID for Claude Models on Google Cloud (Anthropic managed). `ANTHROPIC_GOOGLE_CLOUD_LOCATION` gives it the Google Cloud location, which Claude Code puts in the request URL for that offering. The location defaults to `global` when the variable is unset. The example uses a placeholder project ID and writes out the default location explicitly.

```bash
export ANTHROPIC_GOOGLE_CLOUD_PROJECT="your-project-id"
export ANTHROPIC_GOOGLE_CLOUD_LOCATION="global"
```